Ines runs a small food pantry, and in November she is also the person writing every grant letter and the year-end appeal. She has no time to start each piece from a blank page.

Claude for Nonprofits has a plugin of fundraising skills, used in Claude Cowork, that takes on the first pass of this work. Claude can find funders that give to her cause and check their eligibility requirements. It can pull figures from her past proposals into a new draft, choose a story for her appeal, and compare the pantry's outcomes and spending with an award letter. To start any of these, Ines describes the task and shares the pantry's documents. What comes back is research or a first draft, which she reviews before she uses it.